**Missing folders, Git LFS, and file permissions in Code tab sessions**

A folder that no longer exists, file permissions that prevent access, or a Git repository that needs Git LFS on a machine without it can each stop a session from opening in the **Code** tab of Claude Desktop. Restarting the app or selecting a different folder are the two things to try. The message that points to these causes is `Failed to load session`.